Citation accuracy of 89-98%, up from around 60-70% beforehand, is the improvement that Jason Deniega reported after his product began using Claude 3.5 Sonnet. Deniega is Product Manager at Quillit, a Civicom product for qualitative market researchers whose citations point to transcripts and video recordings. In Anthropic's case study, he called that precision crucial for the confidence clients have in the insights they receive.